# An Upgrade Log: Everyday Habits That Shifted in Claude Code, July 21 to 24, 2026

**After 2.1.217 (July 21).** While drafting a message in the prompt input, I typed `:hea` and a list of suggestions opened. This release had added emoji shortcode autocomplete, where a full shortcode such as `:heart:` inserted ❤️. A colleague who had no use for it turned it off through the `emojiCompletionEnabled` setting.

**After 2.1.218 (July 22).** I ran my usual review command:

```text
/code-review
```

The conversation stayed clear. The command had been changed to run as a background subagent, a separate agent working apart from the main thread, so its review work no longer piled up in my conversation. Stacked slash commands were kept as the target of the review.

**After 2.1.219 (July 24).** My habit had been to use `/fast`, the command for fast mode, with Opus 4.7. That model was removed from fast mode in this version, and `/fast` applied to Opus 5 and Opus 4.8 from then on. I switched to Opus 5 to keep using it.

The same release touched my API project. The claude-api skill was updated so that its default became Claude Opus 5, and it included a migration path from Opus 4.8, the model that my project had been written against.

| Version | Habit affected | Change |
|---|---|---|
| 2.1.217 | Typing in the prompt | Emoji shortcode autocomplete |
| 2.1.218 | `/code-review` | Ran as a background subagent |
| 2.1.219 | `/fast` | Opus 5 and Opus 4.8 only |